Between 1 and 255 characters, with no control characters: those are the rules for the new name when a Claude Managed Agents memory store (a container for agent memories) is renamed on Amazon Bedrock. An empty string falls below the minimum length of 1. The rename is made through the beta endpoint `POST /anthropic/v1/memory_stores/{memory_store_id}`, in a body field that is optional and typed as string or null. That field is `name`.

```json
{"name": "Project Context"}
```